A paralegal has finished a letter in Polish to ZUS on behalf of a client. The substance has been approved by the supervising attorney, but the sentences are clumsy and the form is uneven. She wants the wording and layout cleaned up before it goes out.

This is the job of `redakcja`, one of the skills in the Lawtern plugin for Claude. It performs linguistic, stylistic and formal editing of Polish legal texts, and it applies Lawtern's editing rules. Letters to ZUS, to offices and to other authorities are among the documents the listing names. So are contracts, settlements, terms and regulations, clauses, pleadings and opinions, which means the same skill fits the settlement she has to tidy next week. The Lawtern listing cautions that answers are informational and do not constitute legal advice.